**Q: Fast sanity tests for a Zoom Video SDK Windows integration?**

The Video SDK Windows preflight runbook in the partner-built Zoom plugin (anthropics/knowledge-work-plugins) lists three, which it calls quick probes:

- Token issuance and the join flow succeed once end-to-end.
- Audio/video publish-subscribe operations complete with the expected callbacks.
- Leaving and rejoining works without leaked listener or stream state.

These probes are the sixth part of the runbook, which is meant to be run before deep debugging. They come after the five confirmation steps on integration surface, credentials, lifecycle order, event/state handling and cleanup, and just before the fast decision tree that links symptoms to likely causes.